Preparing a workshop for junior developers, a consultant wants a short list of the usual ways that teams mix agent designs once one design stops being enough.

Anthropic's Building Effective AI Agents guide calls these mixes hybrid architectures and names three common ones:

1. **Hierarchical systems with parallel processing.** A supervisor agent hands work to specialist agents, which coordinate workflows running side by side.
2. **Sequential workflows with dynamic routing.** A linear process calls different kinds of agents depending on intermediate results.
3. **Single agents with multi-agent escalation.** Simple agents do routine work and automatically trigger a multi-agent system on edge cases.

The list is useful for teaching because, in the guide's account, production systems often evolve into such combinations. The consultant can present each of the three as a pairing of two simpler ideas.